**Q: Our room booking MCP server runs nicely on my laptop, and the team wants staff using it through Claude next week. Is there anything we have to add first?**

Yes. The MCP specification requires four protections of every server, and they should be in place before real users connect:

1. **Validate inputs.** An `int` type hint checks only the type, so a booking for hour 99 would be accepted unless you restrict the range.
2. **Control access.** Only people who are allowed to book rooms should be able to book them.
3. **Rate limit tool calls.** One caller shouldn't be able to book every room.
4. **Sanitize outputs.** Data from the API, such as a room name, shouldn't be able to pass instructions to Claude.